Kenji reaches his company's build machine through an intermediate gateway server, and he wrote his gateway account name on the same config line as the gateway's address. Claude Desktop on his Linux laptop now shows "This computer's ssh refuses the jump host's user name", and the last line under **View details** says `the name is the jump host's`.

A jump host is that intermediate server. On macOS or Linux, this card means Claude Desktop couldn't pass the jump host's user name, such as `DOMAIN\user`, to the OpenSSH client. The fix is in the user's `~/.ssh/config`: Kenji removes the name from the `ProxyJump` line and puts it on a `User` line inside the jump host's own `Host` block.